A sourcing lead at a fabrication shop has heard nothing from one supplier for days after the quote deadline and wonders whether to write them off. Step 10 of the supplier-quote-request skill in Claude for Manufacturing does not treat silence as an answer. The quiet supplier is recorded as `no response`, never `declined`, and the sourcing event stays open until the buyer closes it or decides.

For each supplier, the skill tracks the due date, whether the request was sent (according to the buyer), whether the supplier responded, and the days past due, which are computed. These are kept in the `## Sourcing events` block on the Open work page, or printed and marked as not saved. The skill also drafts a chase message for the lead to send, and that draft carries nothing about the other bids.